**A login server that only answers known addresses**

Elena looks after identity systems at a logistics firm. Her login server accepts traffic only from a list of approved IP addresses. Claude's backend needs to reach it, and she would rather not add Anthropic's egress IP ranges to that list.

MCP Tunnels (private beta), which connects Claude to MCP servers in a private network, supports a split-endpoint configuration for this case. The backend-to-backend OAuth calls (discovery, client registration and token exchange) travel through the tunnel. The browser-facing `/authorize` endpoint stays on her existing allowlisted hostname.

The split works because Claude reads `authorization_endpoint` from the auth server's discovery metadata and redirects the user's browser there, without needing to reach that URL itself. Elena adds a gateway route for the auth server and serves metadata in which only `authorization_endpoint` points at the existing hostname, while everything else uses the tunnel URL.